**Q: First day with the Claude API from a terminal. I'm on a MacBook, so what's the quickest way to install the `ant` command?**

You have two short routes. Anthropic's install script fetches the latest release of `ant`, the command-line tool for the Claude API, and it runs without sudo:

```sh
curl -fsSL https://platform.claude.com/install/ant.sh | sh
```

That same line works on Linux and WSL too, which is handy if you switch between machines. On macOS, Homebrew is the alternative:

```sh
brew install anthropics/tap/ant
```

Pick Homebrew if you already manage your Mac's tools with it. Pick the script if you want one command that covers macOS, Linux and WSL.